**My script definitely passes a prompt to `claude -p`, yet it dies with "Input contained only whitespace". How?**

The prompt it passed held nothing but spaces, tabs, or newlines. In non-interactive mode, Claude Code refuses such a prompt instead of sending it, because the API rejects messages with no visible text. When the blank prompt comes from a prompt argument or piped stdin, `claude` exits with:

```text
Error: Input contained only whitespace. Provide a prompt with text through stdin or as a prompt argument when using --print
```

Make sure the prompt includes visible text. If your script assembles it from a variable or a file, check that the variable or file isn't empty before calling Claude Code.